**Who looks at flagged cases once EFS is on?**

*I'm writing our internal runbook. I assumed Anthropic staff would still do the reviewing and we'd only host the storage.*

That responsibility moves to your organization. With Enterprise Frontier Safeguards (EFS, in beta on Claude Platform), Anthropic Human Review is always off. You don't disable it separately: the Claude Console turns it off for the workspace at the moment you save the EFS settings.

From then on, your organization must review any Safety Cases that Anthropic sends you, so your runbook should name who on your team does that. Plan for delivery as well. Safety Cases reach your team through **Safety Case and Transcript storage** or, if your organization has access to it, the Safety Cases API.